Setting up MCP credentials in Claude Managed Agents follows an order, because later steps need an ID from the first. A Go program creates the vault, passes `vault.ID` when it adds a credential, and lists the same ID when it starts a session. The beta SDK mirrors this nesting. Creating and archiving vaults belong to `client.Beta.Vaults` (`New`, `Archive`), and adding or rotating what a vault contains belongs to `client.Beta.Vaults.Credentials` (`New`, `Update`).

```go
session, err := client.Beta.Sessions.New(ctx, anthropic.BetaSessionNewParams{
    Agent:         anthropic.BetaSessionNewParamsAgentUnion{OfString: anthropic.String(agent.ID)},
    EnvironmentID: environment.ID,
    VaultIDs:      []string{vault.ID},
})
```